Five cents separated the two subagent setups once Anthropic priced its coding benchmark by successes: $4.81 USD with the delegation prompt and $4.86 USD without it, for Claude Opus 5.5 at `medium` effort directing Claude Haiku 5.5 subagents on Claude Managed Agents. Both fell between the single-model results, which were $2.92 USD for Claude Opus 5.5 at `low` and $6.63 USD at `medium`. The measure is cost per passed attempt across 134 repository tasks graded by hidden tests, counting token costs at list prices and no session runtime.